`GetKey`, `UpdateKey`, and `DisableKey` share the route `/v1/organizations/external_keys/{id}` on Claude Platform on AWS, authorizing `GET`, `POST`, and `DELETE` respectively. The `{id}` segment holds the AWS KMS key ARN in URL-encoded form. Two more encryption key IAM actions cover the collection: `RegisterKey` authorizes `POST /v1/organizations/external_keys`, and `ListKeys` authorizes `GET /v1/organizations/external_keys`. All five are account-scoped. Naming a workspace ARN on them does nothing, and the statement needs `Resource: "*"`.